Two pairs of workspace settings exist in the `ant` CLI, and only one pair is right for Claude Models on Google Cloud (Anthropic managed). A value given through `--workspace-id` or `ANTHROPIC_WORKSPACE_ID` goes out as an `anthropic-workspace-id` header, and requests to this offering must not include that header, since the workspace ID is part of the URL. Use the Google-specific pair: the flag `--google-cloud-workspace-id` or the variable `ANTHROPIC_GOOGLE_CLOUD_WORKSPACE_ID`.